# Reference card: prompt caching for a chat backend

**Purpose.** Prompt caching lets the Claude Messages API resume from a prefix it has already processed, which cuts cost and processing time.

**Switching it on.** The easiest method is automatic caching, a single top-level field. In the Python SDK:

```python
client = anthropic.Anthropic()

response = client.messages.create(
    model="claude-opus-5-6",
    max_tokens=1024,
    cache_control={"type": "ephemeral"},
    system=system_prompt,
    messages=conversation,
)
print(response.usage.model_dump_json())
```

The alternative is explicit cache breakpoints: at least one `cache_control` placed on an individual content block.

**How long it lasts.** The default minimum lifetime (TTL) is 5 minutes, and every use of the cached content refreshes it. A 1-hour TTL is offered for cases where 5 minutes is too short. One such case is a workload with long responses, where the next request might not start until the lifetime has already elapsed.

**Settings to keep steady.** Switching thinking modes, or changing the budget in extended mode, invalidates cached message prefixes. Cached system prompts and tools can be invalidated as well, since the thinking configuration is rendered into the prompt. A different `output_config.effort` value can do the same.

**Data handling.** Automatic and explicit caching are both eligible for ZDR (zero data retention); restrictions apply to Covered Models. The KV (key-value) cache representations and cryptographic hashes of cached content stay in memory and are not stored at rest. Raw prompt and response text is not stored by Anthropic, with these exceptions: a model's own data retention requirements apply, or storage is needed to comply with law or combat misuse.